Copying `organization_uuid` out of an Activity Feed response looks like a convenient way to configure a verifier for the Access Transparency transparency log (beta), yet it is the wrong place to get it. The value is the same, but it decides whether a signed checkpoint is yours, and the Compliance API is the system you are checking. Open `platform.claude.com/settings/organization` in the Claude Console, take the organization UUID shown there, and build the log's origin string yourself as `axt.anthropic.com/<organization UUID>`. Never read the origin from a response.